**Q: When an MCP extension graduates from Beta to Stable, do I need to update the ID string in my code? I figured there'd be a "beta" suffix that gets dropped.**

No update is needed for that reason. In the Model Context Protocol (MCP), an extension's identifier does not change when its stage changes. The identifier is the unique `{vendor-prefix}/{extension-name}` string, such as `io.modelcontextprotocol/oauth-client-credentials`, and the extension keeps it as it moves among the Experimental, Beta and Stable stages.

One consequence is that an unchanged identifier doesn't tell you that the stage is unchanged. To find the current stage of an official extension, check the tables on the MCP Extensions Overview page at modelcontextprotocol.io/extensions/overview.